**Decision guide: which Claude Code setting controls hooks and mods?**

Start from the outcome you want. In this guide, managed settings are the settings an organization deploys, and mods are plugins whose code registers hooks.

**You want the organization's hooks to run and developers' hooks to stop.** Set `allowManagedHooksOnly` to `true`. Only managed settings accept this Boolean. Unset or `false`, it lets hooks from every settings scope and plugin run. At `true`, it blocks user, project, and local hooks, hooks in agent frontmatter, and the hooks and mods of installed plugins that aren't force-enabled.

**Your only concern is mods that users install.** Use `allowManagedModsOnly`, which blocks just users' mods.

**You want a temporary off switch.** Put `{"disableAllHooks": true}` in any settings file. It turns off hooks, a custom status line, and a custom file suggestion command while leaving them defined. Only managed settings can disable managed hooks, and when several files set the key, the highest-precedence value wins. Location also decides which mods stop: in managed settings, the mods in every installed plugin stop, including the organization's; in any other file, the mods you installed stop and the organization's keep running.

**You want a built-in mod off.** Neither `allowManagedHooksOnly` nor `disableAllHooks` stops the mods built into Claude Code. Each of them has its own switch.

**You want a required hook to resist editing.** One option is to move it from its plugin into the managed settings that set `allowManagedHooksOnly`. It becomes as hard to edit as those settings, though a developer with admin rights on the machine can still change them. Keep any script it runs in a directory that only an administrator can write to on each machine, parent directories included.